# Storefront and portal compared: the two surfaces of ACME Tickets

The ACME Tickets demo in anthropics/commerce-agents has a buyer-facing storefront and a merchant portal. Each has its own mock backend, and both backends work over the same ticketing engine.

| | Storefront | Merchant portal |
|---|---|---|
| What it shows | A map of the room and an itemized all-in price | Each event's pacing |
| What it stages | Checkout | Hold releases, price moves and promotions |
| Backend class | `MockTicketing` | `MockTicketingMerchant` |
| Backend role | `StorefrontBackend` | `MerchantBackend` |
| File | `api/mock_ticketing.py` | `api/mock_merchant.py` |

**On the buying side**, the storefront holds tickets on a server timer, and the page also carries a waitlist, a wallet and transfers. `MockTicketing` treats the session's live holds as the cart. Its `get_disclosure` itemizes the fees, and the rows for resale tickets carry a value score.

**On the selling side**, the portal applies its staged changes from the preview card, and they take effect on the seats the storefront sells. `MockTicketingMerchant` gives the general merchant operations a ticketing meaning:

- Stock is the open count.
- A restock releases held seats through `add_capacity`.
- A price move leaves the fee lines fixed.
- An attempt to pause a tier raises `ChangeNotApplicable`.

Fees appear on both sides in different roles. The storefront backend itemizes them for the buyer, while the merchant backend keeps them unchanged when a tier's price moves. The word "hold" also has two uses. On the storefront it refers to the timed holds that make up a buyer's cart, and in the portal a hold release puts held seats, such as promoter-hold seats, on sale.